An unhappy customer often writes "took forever" or "never again" after a 1-star experience rather than a word like "disappointed." Because customers don't phrase things in standard complaint keywords, a list of Gmail search terms can end up too narrow. That warning appears in `reference/gotchas.md`, the file of known pitfalls that belongs to the review-reputation skill in Anthropic's Small Business plugin.